**I'm writing the on-call runbook for an unhealthy customer-owned storage bucket on the Claude API. Should we fix it quietly first and loop in Anthropic only if we get stuck?**

Reverse that order. When `GET /v1/organizations/external_storage/{external_storage_id}` (Admin API, header `anthropic-beta: efs-2026-10-01`) returns `status.healthy` as `false`, the steps are:

1. Tell your Anthropic account team at once. Sealed Safety Data that doesn't reach your bucket might be lost. One report per failure is enough.
2. Work on fixing the bucket.
3. Get the bucket again about a day after `status.last_checked_at`, the time of the latest check that reached a result. If `status.healthy` is still `false`, go back to step 2.

The loop covers only the fix and the recheck, so you don't report the same failure again each day.